A fitness startup wants smooth camera footage from its Zoom classes, so a developer raises the frame rate to 25 and then receives no pictures at all.

According to the Zoom RTMS troubleshooting guide in the partner-built Zoom Plugin for Claude (repository anthropics/knowledge-work-plugins), missing video data has four causes: a wrong `media_type`, no video enabled, the wrong codec for the frame rate, or individual video mode enabled with no participant subscription sent. The handshake's `media_type` bitmask must include VIDEO (2). A frame rate above 5 fps requires H.264, which is `codec: 7`:

```javascript
video: {
  codec: 7,        // H.264
  resolution: 2,   // HD
  fps: 25          // > 5 requires H.264
}
```

Here resolution 2 is HD. Since 25 fps is above the limit of 5, the codec is the setting this developer should look at.